Having the Anthropic SDK installed for Claude on Amazon Bedrock does not cover the example that lists available models in TypeScript, C#, Go, Java or Ruby. That example depends on an extra package from AWS, its Bedrock client, whose name varies by language:

| Language | AWS Bedrock client |
|---|---|
| Ruby | `gem "aws-sdk-bedrock"` |
| Java | `software.amazon.awssdk:bedrock` |
| Go | `github.com/aws/aws-sdk-go-v2/service/bedrock` |
| C# | `AWSSDK.Bedrock` |
| TypeScript | `@aws-sdk/client-bedrock` |